Marta builds desktop software for a language school. She wants her Windows program to receive the picture and sound of an online lesson as plain data that her own code can process, and she has to know what format to expect before she writes anything.

The Zoom plugin, a partner-built Claude plugin in Anthropic's `knowledge-work-plugins` GitHub repository, includes a guide to this job: capturing raw data from Zoom meetings with the Windows Meeting SDK. The guide is the file `partner-built/zoom-plugin/skills/meeting-sdk/windows/examples/raw-video-capture.md`. It names two formats. Raw video is provided in YUV420, also called I420, and raw audio is provided in PCM. Marta's video code therefore has to accept YUV420 (I420) frames, and her audio code has to accept PCM data.